Claude 3.5 Sonnet was the model Gumroad chose, and Anthropic's case study gives the reasons as its speed, accuracy, and versatility in coding tasks. Gumroad founder and CEO Sahil Lavingia said at the time: "Claude 3.5 Sonnet is the only model fast and smart enough to assist in writing code more efficiently than a human engineer. It has virtually no hallucinations, which is important when writing code, and it's super fast."